**Q: Am I right that Claude's differentiation skill uses a different main support for each kind of writing, and not one all-purpose organizer?**

Yes. The ELA scaffold table in Anthropic's `k12-lesson-differentiation` skill assigns a primary scaffold, the main support for below-level students, to each of three writing tasks. Argumentative or opinion writing gets a claim–reason–evidence frame. Narrative writing gets a story spine or a structured story map. Informational or explanatory writing gets a web organizer that leads to a paragraph frame. The skill tells Claude to make the selection according to the literacy task and not the grade level.